The cap of a session budget in Claude Managed Agents (beta) prevents new calls from running in a session with async tools, but costs can still rise. Open scripts and their open calls can continue, adding to the list cost until they end, and a call that the developer allows at the cap runs. One case differs. When MCP Tasks (long-running MCP calls) are the only calls running on a thread, the server cancels them, ends their scripts and closes those scripts' open calls, even calls that wait on the developer.